# Review thread: a generated schema reused for a strict tool

*Context: a TypeScript service already gets JSON outputs from claude-sonnet-5-6 through the SDK helper for structured outputs. A pull request reuses the same Zod-generated schema for a tool marked `strict: true`, which applies schema rules to the tool's input.*

```json
{
  "type": "object",
  "example": { "room": "4B" },
  "properties": {
    "room": { "type": "string", "x-order": 1, "example": "4B" },
    "note": { "type": "string", "nullable": true }
  },
  "required": ["room", "note"],
  "additionalProperties": false
}
```

**Reviewer:** `x-order` and `nullable` aren't JSON Schema. The Claude API rejects most such keywords with a 400 error naming the keyword. Ours came in through Zod's `.meta()`. Pydantic's `json_schema_extra`, ArkType's `.configure()` and an MCP server's schema sent as a strict tool are other routes.

**Author:** The JSON outputs call never complained about them.

**Reviewer:** The TypeScript helper for JSON outputs, like the Python one, moves those keywords into `description`. Strict tools and raw schemas keep them as written, so we have to delete them here.

**Author:** `note` really can be empty, though.

**Reviewer:** Write `"type": ["string", "null"]`. Had it used `enum`, `const` or `allOf`, we would wrap it in an `anyOf` with a `{"type": "null"}` branch.

**Author:** And both `example` keys?

**Reviewer:** Only the top one fails. `example` returns a 400 error on an object or next to `anyOf` or `$ref`, and elsewhere it is accepted and not enforced. Pydantic's `ge`, `gt`, `le`, `lt`, `multiple_of`, `max_digits` and `decimal_places` follow the same positional rule.

**Author:** Fixed. I also noted that some rules differ on Claude 5.5 and earlier models.